# Briefing: Drafting Standards in the `/legal-response` Skill

**Subject.** Step 5, Generate Response, of the `/legal-response` skill in Anthropic's Legal Productivity Plugin for in-house legal teams.

**What happens.** Claude is told to fill the template with the details gathered from the user and to present the draft to the user for review before sending. The skill does not provide legal advice, so qualified legal professionals should review the text, especially for regulated communications.

**Quality of the draft.** The tone should be professional, clear and not overly legalistic for business audiences. The response should contain all legal elements required for its type, refer to specific dates, deadlines and obligations, give the recipient clear next steps, and carry appropriate disclaimers or caveats.

**Mandatory customization.** The skill states that every templated response MUST be customized. That means correct names, dates and reference numbers; the specific facts of the situation; the applicable jurisdiction and regulation; correct response deadlines based on when the inquiry was received; and an appropriate signature block with contact information.

**Tone.** Four factors govern it:
- Audience distinguishes internal from external, business from legal, and an individual from a regulatory authority.
- Relationship separates a new counterparty, an existing partner and an adversarial party.
- Sensitivity ranges over a routine inquiry, a contentious matter and a regulatory investigation.
- Urgency is either a standard timeline or an expedited response.

**Jurisdiction.** Claude is asked to confirm that the regulations cited are the correct ones for the requester's jurisdiction and to fit timelines to the applicable law. The draft should also include jurisdiction-specific rights information and use legal terminology suited to that jurisdiction.